**Q: We send a memory store's `access` as a number. Any reason to change that before moving self-hosted Claude Managed Agents from 0.16.0 to 0.20.0?**

Yes, and you'd get no warning otherwise. In releases after 0.16.0, the numeric values of `access` trade meanings. A client that keeps sending the same number ends up with the opposite permission: a number that used to mean read-only now grants read-write, and the reverse. The request doesn't return an error.

Replace the numbers with the names. Send `read_only` or `read_write` as the `access` value in every client that sets it.